A developer of a wildlife camera service shrinks each photo until its longest side equals the pixel limit of the Claude model he calls, then assumes Claude sees exactly that. The boxes around animals still come back slightly off.

His shortcut satisfies only one of two constraints. The Claude API resizes an oversized image to the largest size that keeps the aspect ratio and fits both the long-edge limit and the visual-token limit, where tokens are `ceil(width / 28) * ceil(height / 28)`. For most photos and screenshots the token limit is the one that decides.

On the standard tier (models other than Claude 4.7 and later), both limits are 1568. A photo scaled to 1568x882 costs 56 × 32 = 1792 tokens, so it is shrunk again. The fix is to compute the size that passes both checks instead of scaling to the edge.